The promptable class on Claude Platform has six typical members: a coding assistant, a general-purpose assistant, a model gateway or resold API access, an agent or app builder, an open-ended drafting tool, and a video generator. Promptable is one of two classifications for offerings built on Claude, the other being non-promptable. The six entries describe typical versions of these products. A developer whose product works differently classifies it by what its end customers, the people using it, can do.